**Q: Am I right that subagents in the Claude Code Migration Kit's stress test shouldn't just inherit whatever model my session is using?**

Yes. `prompts/03-stress-test.md` tells Claude to set the model explicitly on every subagent call, and inheriting the session's default counts as a deviation that has to be logged. The assignments follow two placeholders filled in from the signed-off Model plan. The translators and the pilot run's implementer use `[implementer model]`. The reviewers and the diff inspector, which compares the two trial translations, use `[reviewer model]`. Fixers also use `[implementer model]`, unless the Model plan says otherwise.